**Q: I'm packaging a local MCP server as an MCPB bundle. I assume there's a permissions section in the manifest where I list the folders and hosts it may touch?**

No such section exists. Anthropic's `local-security.md` reference, part of the `build-mcpb` skill in the `mcp-server-dev` plugin of the `anthropics/claude-plugins-official` GitHub repository, says it directly: "MCPB provides no sandbox." The manifest has no `permissions` block, and the platform enforces neither filesystem scoping nor a network allowlist.

MCPB is the packaging route that bundles a local stdio server with its runtime, so users can install it without Node or Python. The `local-security.md` file covers security hardening for these local servers, and its guidance is about limits that you build into the server yourself.